Henrik administers AWS for a media company. Staging and production run in separate Amazon Bedrock accounts, and his team wants to continue conversations on Claude Sonnet 5.5 in production after starting them in staging. He wonders what he must configure so that Claude's earlier reasoning survives the move.

That reasoning travels in thinking blocks, which are encrypted. On Claude Mythos 5.2, Claude Fable 5.2, Claude Sonnet 5.5, and Claude Haiku 5.5, a block is readable only by its creating account or a linked account. Linking is automatic for accounts in the same Claude Platform parent organization, AWS organization, or Google Cloud organization.

If both of Henrik's accounts sit in one AWS organization, they are already linked. Thinking from an unlinked account would be dropped without an error, and the next response might be slower and use more tokens.